# Getting a tool's arguments and result into an MCP App

Two pieces of data reach an MCP App (an MCP server's interactive UI within a Claude conversation) from the host: the arguments of the tool call, and the result afterwards. That result carries both `structuredContent` and `content`. The JavaScript quickstart prefers the structured object for drawing dice, and shows the text at `content?.[0]?.text` if there is none. On an instance of the MCP Apps SDK's `App` client, arguments arrive at `ontoolinput` and results arrive at `ontoolresult`. `lastArgs` below is a variable that remembers the arguments.

```js
app.ontoolinput = ({ arguments: args }) => { if (args) lastArgs = { ...lastArgs, ...args }; };
app.ontoolresult = ({ structuredContent: sc, content }) => {
  document.getElementById("summary").textContent =
    sc ? sc.count + "d" + sc.sides + " → total " + sc.total : (content?.[0]?.text ?? "?");
};
```